A front-end developer named Arjun is reviewing a generated report page and wants to know which outside scripts it loads and how the page is divided. The base template of the `/build-dashboard` skill, in the `data` plugin of Anthropic's anthropics/knowledge-work-plugins repository, loads two libraries from cdn.jsdelivr.net. Each script tag carries a sha384 `integrity` hash and `crossorigin="anonymous"`:

```html
<script src="https://cdn.jsdelivr.net/npm/chart.js@4.5.1" integrity="sha384-jb8JQMbMoBUzgWatfe6COACi2ljcDdZQ2OxczGA3bGNeWe+6DChMTBJemed7ZnvJ" crossorigin="anonymous"></script>
<script src="https://cdn.jsdelivr.net/npm/chartjs-adapter-date-fns@3.0.0" integrity="sha384-cVMg8E3QFwTvGCDuK+ET4PD341jF3W8nO1auiXfuZNQkzbUUiBGLsIQUE+b1mxws" crossorigin="anonymous"></script>
```

The body is a `dashboard-container` element. Inside it Arjun finds a header with the title and filters, then sections with the classes `kpi-row` for headline-number cards, `chart-row` for charts and `table-section` for the data table. A footer closes the page:

```html
<footer class="dashboard-footer">
    <span>Data as of: <span id="data-date"></span></span>
</footer>
```